A bill mistaken for a receipt sits in the archive until it is past due. To avoid that, Anthropic's Small Business plugin gives Claude a test: has the money moved? An invoice number, due date, amount owed and payment instructions mark a request for money still unpaid, which makes the email a bill and sends it to the `ap-processor` skill. Confirmation of money already paid makes it a receipt, which is generally handled and filed. The test appears in the handoffs reference of the inbox-manager skill.